**Two terms for following proxy routes in Claude Desktop on 3P**

A help desk lead at a logistics firm keeps getting tickets about which proxy Claude Desktop on 3P is using. Some laptops have a proxy in their management profile, while others have only system settings. Two terms sort this out.

"The pinned key" is either of two managed configuration keys: `egressProxyUrl`, which holds a proxy URL, or `egressProxyPacUrl`, which holds the URL of a PAC (proxy auto-configuration) script. Pinning needs Claude Desktop 1.44121.1 or later.

"App proxy" is the proxy from the pinned key when one is set. Without a pinned key, it is the proxy from the OS proxy settings. PAC rules apply per request.

So for each ticket, she first checks whether the laptop's configuration contains a key like this:

```json
{
  "egressProxyUrl": "http://proxy.example.com:8080"
}
```

If it does, that is the app proxy; otherwise she looks at the OS settings.